In the tax-season-organizer skill from Anthropic's Small Business plugin, US self-employment (SE) tax is calculated as annualized net profit × 0.9235 × 0.153, where annualized net profit means projected full-year net profit. The skill then halves the SE tax, because the deductible half offsets income. Adjusted net follows from that: annualized net profit − (SE tax / 2).